**The last cache breakpoint as an accounting boundary**

The last cache breakpoint in a Claude API request is the point where prompt caching stops applying, and the `usage` report is split at that position. A breakpoint comes from `cache_control`, either placed on a content block or applied automatically from the top level of the request. Tokens ahead of it appear as `cache_read_input_tokens` if they were already cached, or as `cache_creation_input_tokens` if this request is caching them now. Tokens that follow it appear as `input_tokens` and are not eligible for the cache.